A Go service for a greenhouse operator uses Claude's beta agent calls to review sensor logs. After the upgrade some type names are undefined while similar-looking ones still compile, and the developer can't see the pattern.

The rule in v2 of the Claude API Go SDK (API version `2026-10-21`) is required versus optional. A required field with one possible value used to have an enum, such as `BetaManagedAgentsTextBlockType` with its constant `BetaManagedAgentsTextBlockTypeText`. It now uses a type from the `shared/constant` package, as `TextBlockParam.Type` already did. Nearly all such fields are the `Type` field of a struct under `client.Beta`: Agents, Deployments, Deployment Runs, Dreams, Environments, Memory Stores, Sessions, User Profiles and Vaults.

An optional field, such as `BetaManagedAgentsBashToolConfigParams.Type`, keeps its enum, so code that uses it continues to compile.